Overnight, a competitor-analysis agent searches, reads and summarizes across a long chain of steps. Its developer has been pasting "you have limited room, wrap up soon" into the prompt to stop jobs from sprawling. Task budgets on Claude Platform address this need. A task budget gives Claude a token budget that covers the full agentic loop, meaning the entire multi-step job, and it helps the model self-regulate on long agentic tasks. The budget is advisory: it is guidance for the model to work with. It is also a separate feature from the effort parameter (`output_config.effort` in the Messages API), which is a level such as `low` or `high` that sets how much work Claude puts into a response.